ChatAndBuild is an AI-powered no-code app development platform. People describe what they want in natural language, and the platform helps them create sophisticated AI applications with no coding experience required. Anthropic's customer case study on the company describes its users as everyday people, ranging from PE teachers to entrepreneurs, and presents ChatAndBuild as a customer that builds on Claude.